Step 3 of the month-end-prep skill in Anthropic's Small Business plugin handles processor payouts on a Xero ledger. It searches the unreconciled bank transactions for lines whose payee or reference names Square, Stripe, PayPal or Shopify Payments, then lists them per processor as action items, for example "Stripe: 4 payouts, AUD 3,180, unreconciled." Xero customers commonly receive Square, Stripe and PayPal payouts through a bank feed, so the payout is already a bank line in the ledger, and what matters is whether it has been matched.